# Reading the log of the Claude Code VS Code extension

The Command Palette command **Claude Code: Show Logs** opens the log of the Claude Code VS Code extension. Four strings in it are worth knowing.

| Search for | When to look | What to do with it |
| - | - | - |
| `an authority that Claude Code does not trust` | Voice dictation or the **Cloud** tab fails on a network whose proxy inspects TLS traffic | Both features can fail until Claude Code trusts the proxy's certificate, so set up that trust. |
| `WebSocket error` | Dictation shows `Dictation error: Couldn’t connect to the speech service`, or `Dictation error: WebSocket error:` on earlier versions | Read the newest such line. A certificate error such as `unable to get local issuer certificate` confirms the cause. |
| `NODE_EXTRA_CA_CERTS` | The error came back after you set this variable to the proxy's certificate file | If Claude Code can't use the file, the matching line gives the reason. |
| `Ctrl+J in the chat input still inserts a newline` | `Ctrl+J` still adds a line after you unbound it in `keybindings.json` | Fix the problem that the message names. |

The third search comes after a proper retry. `NODE_EXTRA_CA_CERTS` is the variable in the `env` block of `~/.claude/settings.json` that points Claude Code at the proxy's root CA certificate, a fix that needs extension version 2.1.307 or later. Once it is set, run **Developer: Reload Window**, and then either start a dictation recording or open the **Cloud** tab. If a **Reconnect** option appears, click it.

The fourth string concerns the prompt box, where unbinding `Ctrl+J` needs extension version 2.1.309 or later and a window reload.